Remove the dependency, open-source the product, or re-architect: these are the decisions posed when a GPL-family copyleft dependency sits in a distributed product. Filing, changing the mark, or clearing it with a consent agreement are the ones posed when a proposed trademark hits a conflict in clearance. Where a patent blocks freedom to operate (an FTO blocker), the question is whether engineering, product or the general counsel (GC) makes the call. All of these prompts come from the escalation questions in the cold-start-interview skill of the ip-legal plugin, published in Anthropic's claude-for-legal repository.